Five is the upper limit on invoice or bill suggestions shown to a user who started from a transaction hash, on the view that offering too many choices is worse than offering too few. The list is numbered and begins with the best fit. Confidence tier, dollar amount, customer or vendor name, document number (`invoiceNumber`/`billNumber`) and due date appear on each line, along with `primaryMatchFactors` values such as `contact_match` and `amount_exact`. These presentation rules come from the `tres-invoice-bill-matching` skill of the TRES Finance plugin for Claude Code.